**Claude summarized the lint results and stopped while the build was still going**

*I gave Claude two slow tools through async tools on the Messages API. Lint came back, Claude told me about it and ended its turn. Have I misconfigured something?*

Nothing is misconfigured. With async tools, your application marks a slow call as `"running"` in a `tool_result` and sends the outcome later. Claude can end its turn during that time for ordinary reasons. Reporting on one finished call while another runs, as it did with your lint results, is one of them. Answering the user is another.

Such a turn ending is a normal part of the conversation, and the build work is still open. When the build finishes, send its result in a new `user` message and Claude picks up from there.